**If changing history invalidates thinking on Claude Fable 5.2, do I have to avoid compaction and context editing altogether?**

No. What matters is who makes the change. Preserved thinking, the Claude API check that ties each `thinking` block to the conversation that produced it on models like Claude Fable 5.2, compares the conversation as your client sent it. The API's own server-side threshold compaction and its context editing therefore never count as edits. Client-side compaction does count: when your code condenses the history before sending, the earlier turns in the request differ from what the block's `signature` recorded, and you lose the reasoning after that point (`drop_block`) or the request fails (`error`).